A law firm's Claude Team owner has four plugins: one everybody must keep, one most people want, one for specialists, and one unfinished.

Installation preferences cover these cases. Each plugin in an organization marketplace (its distributed plugin collection, on Team and Enterprise plans) gets one of four:

- "Required" pre-installs it for all members with no option to remove it.
- "Installed by default" pre-installs it for all members, who can turn it off.
- "Available to install" lists it on the Discover tab for members to add themselves.
- "Not available" hides it entirely, which suits staging or deprecating plugins.

The first two also install in Claude Code for users signed in with their Claude account. There, hooks, sub-agents, and MCP servers run on the user's computer, and a "Required" plugin can't be disabled. She should review a plugin's hooks before choosing "Required."